A developer at a public university builds a course catalog assistant for staff. Gathering details for Anthropic's approval, she gets stuck on questions written for businesses, such as revenue and majority owner.

The Enterprise Frontier Safeguards (EFS, in beta) application asks universities and public bodies for different details. As a public university, hers adds an accreditation ID and a government web page that names it. It can skip the finance figure, the majority owner, and the registration number.

A private university adds only an accreditation ID and skips only the registration number, so it still gives a finance figure and majority owner.

A public body, such as a government agency, adds a government web page that names it. It can skip the finance figure, the majority owner, and the registration details, which are the registration country, number, and date.